**A header alone doesn't make waiting safe**

Your refresh code sees a `retry-after` header on a service-unavailable response and prepares to sleep. It should read the body first. In Linked billing, a beta feature of Claude Platform OAuth, waiting and resending is right only if `"type": "error"` also sits at the body's top level. The two marks together identify a `503` refusal, in which `auth.claude.com` revoked nothing and the header gives the minimum delay. One mark, or none, means the customer's refresh token may already be used, and the rule for any other `5xx` applies.